A law firm gives its staff Claude Enterprise, and the developer who maintains its billing system is asked to show how much Claude spend belongs to each internal cost code. Today she keeps a spreadsheet that maps claude.ai project names to codes and reconciles it by hand.

Project tags, a beta feature for Claude Enterprise organizations, do this job. A project tag is a label that the organization puts on a claude.ai project, for example `cost_code` set to `CC-4410`. Tags classify Claude Enterprise usage and cost by the codes that the firm already uses, so nobody has to invent a new scheme. Reports then group usage and cost by project tag. Because the Admin API lets an organization's own systems set the tags, her billing system can label the projects directly. Requests to the project tag endpoints carry the beta header value `ce-project-tags-2026-10-09`.